Veterinary receptionists using a scheduling agent complain that it sometimes works through lookup after lookup with nothing on screen. The developer's first idea is to append "give an update" after every tool call.

A Claude agent can go quiet during a long run of tool calls while a person waits, but a nudge on every step is more than the problem needs. The pattern on the Claude API is to count the tool-calling steps that show the user nothing and, only after several of them, append a turn-scoped system message: an entry with `"role": "system"` and `"clear_at": "next_user_message"`, whose instruction lasts until the next user message. The reminder then arrives only when it's needed.

The pattern uses two betas, `thinking-display-updates-2026-08-18` and `mid-conversation-system-clear-at-2026-08-21`. Reminders should stop after two or three if the turn stays quiet, because Claude Sonnet 5.5 can read frequent text after tool results as a prompt injection.